**Before I propose re-architecting our increasingly complicated Claude support bot, is there anything cheaper I should rule out?**

Yes. Your application architecture can evolve to match a chatbot's growing complexity, but less exhaustive options deserve consideration before you add further layers. One is prompt engineering: check that you are making the most of the prompts you already have and optimize them, using Anthropic's prompt engineering guides to write the most effective versions.

The other lighter option is adding tools to the prompt, which can include prompt chains. A new layer such as a separate intent classifier is suggested for bots whose tasks are incredibly varied, and it brings an additional call to Claude that can increase latency.